A recipe app's developer wants a debug console that shows two things live: the words Claude writes and the search arguments Claude is building for the app's pantry tool. His code reads only text, so the arguments never show up.

In a streamed Claude API tool-use turn, both arrive as `content_block_delta` events, and `delta.type` tells them apart. A `text_delta` holds text in `event.delta.text`. An `input_json_delta` holds a fragment of the tool input in `event.delta.partial_json`. With the beta tool runner of the TypeScript SDK, where `messageStream` is one turn's stream:

```typescript
for await (const event of messageStream) {
  if (event.type !== "content_block_delta") continue;
  switch (event.delta.type) {
    case "text_delta":
      process.stdout.write(event.delta.text);
      break;
    case "input_json_delta":
      process.stdout.write(event.delta.partial_json);
      break;
  }
}
```

The fragments arrive immediately when the tool has `eager_input_streaming: true`. Without that flag, the API buffers each parameter and the fragments come in one burst at the end.